More AI agents than employees: that was the internal tally at one remote-first company, which had deployed 800+ agents. The same company reached 89% AI adoption among all its staff, a level it had never hit before, and saw Anthropic app usage grow tenfold from one year to the next. These three figures are the headline results Anthropic reported for Zapier in its Claude Enterprise case study.